The head of research at a young biotech company oversees people with very different days: one reads papers, two analyze sequencing data, one looks for new medicines, and one plans human studies. Before recommending a tool, she asks whether it suits the whole group or only one specialist.

For the Bio Research plugin for Claude, the common workflows include five: literature review, single-cell analysis, sequencing pipelines, drug discovery research, and clinical trial design. Her reader fits literature review, which can draw on PubMed and preprint servers. The two analysts fit single-cell analysis and sequencing pipelines, with scvi-tools and nf-core available. The scientist seeking new medicines fits drug discovery research and can explore drug target databases. The study planner fits clinical trial design, since Bio Research browses trial registries and generates protocols.